Twenty cents per million tokens is what a cache hit costs on three Claude models with very different base input prices: Claude Fable 5.2 ($8), Claude Opus 5.6 ($4) and Claude Sonnet 5 ($2). The match arises because prompt caching applies a different cache read multiplier to each. Sonnet 5 pays the standard 0.1x. Opus 5.6 pays 0.05x, as do Opus 5.5, Sonnet 5.6 and Sonnet 5.5. Fable 5.2 pays 0.025x, a rate it shares with Claude Mythos 5.2, Fable 5.1 and Mythos 5.1.